**Question:** I've written plenty of Python and I dislike needless wrappers. The MCP Python SDK already gives me a client session, so why does the Claude Academy example in the Vertex AI course put its own class around it?

**Answer:** The reason is cleanup. The client session, which is the MCP Python SDK's actual connection to a Model Context Protocol (MCP) server, holds resources that must be cleaned up when the application is done with it. The example in the Claude Academy course on Claude with Google Cloud's Vertex AI wraps the session in a custom MCP client class so that connection management and cleanup happen automatically. Application code then works with the custom class and doesn't need to manage the session's connection or release its resources itself.